A regular expression that pulls details out of error strings sits in the middle of a Go crossword-clue generator. Its author wants to see exactly what was sent to the Claude API and what came back when a call is rejected.

With the Anthropic Go SDK, the way to do this is the `errors.As` pattern, which extracts the `*anthropic.Error` that the SDK returns for non-success statuses. From it, `RequestID` identifies the request, while `DumpRequest(true)` and `DumpResponse(true)` give the serialized HTTP request and response.

```go
_, err := client.Messages.New(ctx, params)
if err != nil {
	var apierr *anthropic.Error
	if errors.As(err, &apierr) {
		println("Request ID:", apierr.RequestID)
		println(string(apierr.DumpRequest(true)))
		println(string(apierr.DumpResponse(true)))
	}
	panic(err.Error())
}
```

For an error status, the text of `err.Error()` includes the status code and any request ID.